**Required fields for a custom tool**

*Minimum definition for a custom tool on a Managed Agents agent? And can the name be `orders.lookup`?*

Four fields are required: `type: "custom"`, `name`, `description` and `input_schema`. A dot is not allowed in the name, which must be unique and match `^[a-zA-Z0-9_-]{1,128}$`: 1 to 128 letters, digits, underscores or hyphens.

```json
{
  "type": "custom",
  "name": "orders_lookup",
  "description": "Look up an order by its ID.",
  "input_schema": {
    "type": "object",
    "properties": {"order_id": {"type": "string"}},
    "required": ["order_id"]
  }
}
```

The `description` cannot be empty, and the agent reads it to decide when to use the tool. The `input_schema` is a JSON Schema with `type: "object"`, where `properties` and `required` are optional. Put the object in `tools` on `POST /v1/agents` (Claude API, beta header `managed-agents-2026-04-01`).